**Preflight checklist for a bulk invitation job (Claude Admin API, Python SDK)**

Before a script sends a batch of invitations to a Claude Console organization, it should settle two questions: which organization it is talking to, and which credential it is sending.

**1. Confirm the organization.** `client.organization.retrieve()` returns the `id` and `name` of the organization that the credential belongs to. The code is identical for an Admin API key read from `ANTHROPIC_API_KEY` and for an access token read from `ANTHROPIC_AUTH_TOKEN`.

**2. Do not treat that success as proof of the credential.** Since either credential can read the organization, a printed name says nothing about which one was used. With both variables set, the SDK and the `ant` CLI send the API key.

**3. Check the environment directly.** By default, inviting a member in a Claude Console organization accepts only an access token with the `org:admin` scope. The job therefore needs the token variable set and the key variable absent.

**4. Send the invites and record the results.** Each call takes an `email` and an organization `role`, and the response includes `status` and `expires_at`.

```python
import os
import sys

import anthropic

if "ANTHROPIC_API_KEY" in os.environ:
    sys.exit("Unset ANTHROPIC_API_KEY, or the key is sent in place of the token.")
if "ANTHROPIC_AUTH_TOKEN" not in os.environ:
    sys.exit("Export an org:admin access token in ANTHROPIC_AUTH_TOKEN.")

client = anthropic.Anthropic()

organization = client.organization.retrieve()
print(f"id: {organization.id}")
print(f"name: {organization.name}")

for email in ["ana@example.com", "ben@example.com"]:
    invite = client.organization.invites.create(email=email, role="developer")
    print(invite.id, invite.email, invite.status, invite.expires_at)
```

**5. Know when the checklist does not apply.** A Claude Enterprise organization invites people with the User management samples instead.